To see which prediction market wallets rank highest, what they are purchasing, and the net flow of large "whale" trades in each category, a user can ask Claude for the Smart Money data of the Polywhaler plugin. The ranking is ordered by Smart Money Score. That score is estimated algorithmically from public trading activity, and Polywhaler's listing warns that it is neither financial advice nor a finding about any person.